**I saved a token for a Claude Tag connector last week and need to copy it for something else. Where's the reveal button?**

There isn't one. A credential saved for Claude Tag is not displayed again, because the credential setup screens are write-only: you can enter a value there, but you can't read it back. After saving, the credential is kept in a separate credential store, and Agent Proxy, the network layer between the session's sandbox and external hosts, retrieves it and injects it into outbound requests that match a rule. If you need the token for another purpose, you'll have to get it from somewhere other than the Claude Tag setup screens.